**PHP SDK, session update. Where does the null go if I want to drop the budget? We also have Rust, Java and Go clients to fix.**

In PHP, it goes in the extra body parameters of the request options. Each of the four SDKs has its own form for removing a Claude Managed Agents (beta) session budget:

- PHP: `requestOptions: ['extraBodyParams' => ['budget' => null]]`
- Rust: `.budget(Nullable::Null)`
- Java: `.budget(Optional.empty())`
- Go: `Budget: param.NullStruct[anthropic.BetaManagedAgentsBudgetLimitParam]()`

All four express the JSON `"budget": null`, which removes the spend cap entirely and resumes the work that the budget paused. Check that removal is what you want before you ship it: the step is one-way, and that session can never get a budget again. To keep a cap, update the session with a new `max_list_cost`.